**Choosing exit conditions for a Managed Agents event loop**

Breaking on every idle status is a bug: the Claude Managed Agents session may be idle only because it expects something from the client, and leaving then abandons the turn. A correct Python loop stops in two situations, when the session terminates and when it goes idle for a reason other than waiting on the client.

```python
with client.beta.sessions.events.stream(session_id=session.id) as stream:
    for event in stream:
        terminated = event.type == "session.status_terminated"
        finished = event.type == "session.status_idle" and event.stop_reason.type != "requires_action"
        if terminated or finished:
            break
```

The stop reason that keeps the loop going is `requires_action`.